**Does the Anthropic application from a vendor's link only ask about that vendor's tool, or will I need details on the other places we use Claude?**

You'll need details on the other places too. The application in the Verification Portal, where you request zero data retention or Enterprise Frontier Safeguards (in beta), draws on two technical teams.

Cloud admins supply the IDs of your other Claude organizations and of the AWS accounts, Google Cloud projects, and Azure subscriptions that use Claude. For Google Cloud, give project numbers.

Your product team answers whether people outside the company use a product you built on Claude and whether those people can prompt the model. It also provides a link to that product with a short description.